**Microsoft Learn in the Claude Marketplace**

Microsoft Learn is a plugin listed in the Claude marketplace at claude.com/marketplace/plugins/microsoft-learn. The listing carries an "Add to Claude" link and sums up the plugin's purpose in one line: "Search trusted Microsoft docs to power your development". Its intended use is development work in which someone needs to look up Microsoft's documentation.

Behind the plugin is the Microsoft Learn MCP Server. MCP stands for Model Context Protocol, and an MCP server offers tools that an AI application, called the client, can call. According to the marketplace listing, this server enables clients like GitHub Copilot and other AI agents to bring in trusted and up-to-date information directly from Microsoft's official documentation. The words "trusted" and "up-to-date" are the listing's own description. GitHub Copilot is given as one example of a client, alongside the broader group of other AI agents.

Two technical properties describe how a client reaches the server. It is a remote MCP server, and it uses streamable HTTP.

Once a client is working with the server, three kinds of activity are available:

1. Searching through Microsoft documentation.
2. Fetching a complete article.
3. Searching through code samples.

Two of these activities are searches, one over documentation and one over code samples. The remaining one is a retrieval that returns an article in full.